Comparing an Admin API listing of Claude Platform workspaces with the Claude Console can turn up a row that only the Console shows. List Workspaces skips the default workspace unless `include_default=true` is part of the request. To read that workspace's ID without writing code, look in the **ID** column of the Console's Workspaces page (`platform.claude.com/settings/workspaces`), which includes it.